**Q: I'm new to this and figured a serious iOS app should replace Zoom's default meeting UI with a fully custom one from day one. Is that what the Zoom plugin recommends?**

No, it advises the more conservative route. The Meeting SDK iOS Guide in the partner-built Zoom plugin (anthropics/knowledge-work-plugins on GitHub) covers both the default UI and custom UI, but its practical guidance says: "Move to custom UI only where UX requires it." UX is user experience, so the move is conditional on a real need in how the app should work for its users. Custom UI is the third item in the guide's list, after a stable join path on the default UI and after host-start and advanced features.